**I was under the impression that a failing tool can only send the model an error string. Is that still the only option with the TypeScript tool runner?**

No. With the beta tool runner in the Anthropic TypeScript SDK, a tool's `run` function can throw a `ToolError`, which carries structured content blocks as the error result. The runner catches the error and sends that content back to the model with `is_error: true`.

```ts
import { ToolError } from '@anthropic-ai/sdk/resources/beta/messages';

// inside a tool's run function
throw new ToolError([{ type: 'text', text: 'Failed to take the screenshot' }]);
```

One exception applies. When the `ToolError` comes from a browser toolset or a computer toolset, only its text blocks are sent, so other blocks such as images don't reach the model in that case.